**Q: I understand the frontmatter fields for plugin agents, but what actually goes inside those `<example>` blocks, and what do I write below the frontmatter?**

The sample `code-reviewer` agent in the create-cowork-plugin component schemas (anthropics/knowledge-work-plugins) shows the pattern. Each `<example>` block in the `description` holds a Context line, a user message, an assistant reply, and a `<commentary>` explaining why the agent triggers:

```markdown
<example>
Context: User is about to merge a PR
user: "Review this before I merge"
assistant: "Let me run a comprehensive review using the code-reviewer agent."
<commentary>
Pre-merge review benefits from the agent's structured analysis process.
</commentary>
</example>
```

The Markdown body after the frontmatter opens with the agent's role ("You are a code review specialist..."), then sets out its core responsibilities, its analysis process and its output format. In the sample, findings are grouped by severity as Critical, Warning or Info.